# Design note: how Claude Code managed settings affect skills-directory plugins

A skills-directory plugin is a folder with a `.claude-plugin/plugin.json` saved under `~/.claude/skills/` or a project's `.claude/skills/`. It comes from a user or a repository, not from a marketplace, and an administrator can make Claude Code skip it through managed settings.

## Locking customization to plugins

`strictPluginOnlyCustomization` accepts `true` or an array naming the kinds of customization to lock:

```json
{ "strictPluginOnlyCustomization": ["mcp"] }
```

The effect is wider than the array suggests. Locking any one kind causes Claude Code to skip each skills-directory plugin entirely, whichever components it contains. A plugin with only agents and hooks is still skipped under the setting above.

## Restricting marketplace sources

Two list settings treat these folders as a source written `{ "source": "skills-dir" }`. A `strictKnownMarketplaces` allowlist blocks them by leaving that entry out. A `blockedMarketplaces` list blocks them by including it:

```json
{ "blockedMarketplaces": [{ "source": "skills-dir" }] }
```

## What users see

No error appears, and the plugin is missing from both `/plugin` and `claude plugin list`. Its agents, hooks, MCP servers, and `/<name>:<skill>` commands are gone. A root-level `SKILL.md` still loads as a plain skill when skills aren't one of the locked kinds, so `/<name>` runs and the `/plugin` **Installed** tab shows it under **Skills**.

## Remaining routes

A user can still get the whole plugin by adding it to a marketplace the organization allows and installing it from there. Starting `claude` from the shell with `--plugin-dir` and the folder's path loads it for a single session, unless the administrator has turned off that flag as well.